**Q: I'm new to this. Why can't a `prependPlugins` list remove sec-default in a Cowork cloud session, when it can elsewhere in Claude Code?**

It comes down to who can write the list. `prependPlugins` normally lets an organization define Claude Code's prepend tier, the plugins that sit above the ones a person installs, and it may omit sec-default, the built-in mod that shields the organization's policy from those plugins. In a Cowork cloud session that asks its organization for its managed settings, the only such list the session can hold comes from a file in its container. The session can write that file as well as its environment can. A list from that file may therefore add a hold but never lift one, so leaving sec-default out of it does not unseat the mod.